The limit on changes applies whenever a platform on Claude Platform needs to replace the user profile of an Enterprise Frontier Safeguards (EFS) customer, and the replacement must stay within it. The default for a customer who is still being served is no replacement at all: their user profile shouldn't change. Deleting the old profile removes its eligibility mark, so a customer who keeps zero data retention (ZDR) is moved to a new, approved profile beforehand.